For aggregated analysis, Anthropic is not limited to looking at survey or interview answers in isolation. Other data from a participant's account may be joined with the material gathered in an Anthropic research study, survey, or interview such as Anthropic Interviewer. The Supplemental Anthropic Interviewer Privacy Policy provides for this combination and names the gathered material Study Participation Data.